**Post-incident write-up: duplicate restock orders from a Claude Managed Agents client**

This write-up describes an invented but plausible failure in a TypeScript client for a Claude Managed Agents session created with async tools, the setting under which the agent continues working while tool calls are open.

*What happened.* A custom tool (one that the client's own code runs) placed restock orders with a supplier. One call was executed twice, and two overlapping calls corrupted a shared running total.

*Cause 1: no memory of calls.* The client was adapted from Anthropic's "Reference: Custom Tool Loop" sample, which exists for Python and TypeScript. That loop functions with async tools, but it doesn't track which calls it has begun or answered. More than one idle event can list the same call, including a call already in progress, so the second listing triggered a second order. A loop with no record is acceptable only for tools that are safe to repeat, and ordering stock is not.

*Cause 2: unprotected shared state.* The team had correctly moved slow tools to the background so the loop could keep consuming the stream. They overlooked that calls can overlap in time, and both calls updated the same total.

*What was not at fault.* The loop's exit rule, known as the idle-break gate, was correct and is unchanged by async tools: continue reading at a `requires_action` idle, and stop at every other kind of idle.

*Fixes.*
1. Save a call's event ID before starting the tool, and skip any ID already saved.
2. Save the result before sending it to the session.
3. Keep both records in storage that survives the client process, so a restart doesn't erase them.
4. Guard everything that the tools share.